A repository containing a `claude-lock.json` file next to files that describe Claude Platform resources points to one particular command. That command expects a layout defined for each kind of resource, works out a file's kind by inference, and follows path references from one file to another. Running it in continuous integration (CI) is a documented setup. It is `ant apply`, part of Anthropic's `ant` command-line tool.